No session update accepts a change to `async_tools`, the Claude Managed Agents field that lets an agent keep working during tool calls. The value chosen at creation stays for good: a session made without async tools never gains them, and a session made with them cannot turn them off. In the Python SDK the field goes into the create call next to `agent` and `environment_id`:

```python
session = client.beta.sessions.create(
    agent=AGENT_ID,
    environment_id=ENVIRONMENT_ID,
    async_tools={"type": "enabled"},
)
```